**Q: Hackathons for AI adoption in life sciences: worthwhile, per Anthropic?**

Yes. Anthropic's Enterprise AI Transformation Guide for Life Sciences tells organizations not to overlook experiential learning, and hackathons are the example it gives. The guide argues that hackathons bring an energy and a level of experimentation that top-down training never achieves. Its reasoning is that when teams compete to solve real problems with AI, learning happens organically and enthusiasm builds. The recommendation sits in Step 3 of the guide, "Scale impact," under the advice to turn successful pilots into a launchpad for AI upskilling.